Generated spreadsheets commonly suffer from truncated text, pictures sitting on top of data, and cells with too little or too much room. These flaws can be caught before the file is opened if the request tells Claude to inspect its own work. In the Claude app, that means including a quality check in the prompt, either the brief "verify everything displays correctly" or a specific instruction that column widths and row heights fit the content and that images stay small thumbnails clear of the text.